Quick subject-line suggestions in a newsletter editor run with thinking turned off, while its long-form writing chat uses it. Middleware now stamps the same extra thinking option on all traffic, and the subject-line calls have started returning 400s.

The option is `thinking.block_binding`, a beta object sent under the header `thinking-binding-controls-2026-08-01`. It governs preserved thinking, which checks replayed `thinking` blocks against the conversation before them. Sending it with thinking type `"disabled"` is a 400 on every Claude model, so moving those calls to another model will not help.

The middleware should attach the object only where the thinking type allows it. On a model that runs the check, such as Claude Sonnet 5.5, the type is `adaptive`:

```json
"thinking": {"type": "adaptive", "block_binding": {"prefix_mismatch_behavior": "drop_block"}}
```

Requests that stay `"disabled"` go out without `block_binding`.